**What does an approval-gated tool look like in Python?**

*Could someone show a minimal refund tool for a Claude API agent with async tools that can't pay without approval?*

Give `issue_refund` just the refund's ID and check it against a store that only your approval system fills:

```python
# Filled by the approval system, never by the conversation.
approved_refunds: set[str] = set()


def issue_refund(refund_id: str) -> dict[str, str]:
    if refund_id not in approved_refunds:
        return {
            "status": "failed",
            "content": f"Refund {refund_id} has no approval on record. Nothing was paid.",
        }
    # Payment code goes here.
    return {"status": "completed", "content": f"Refund {refund_id} is paid."}
```

Without an approval, the function returns `status: "failed"` and pays nothing. In the payment step, pay each refund only once and read the amount and payee from your own refund record. Your agent loop then places the returned `status` and `content` in the call's `tool_result` block.